**Q: My understanding is that the client-review skill in anthropics/financial-services reports performance both account by account and for the whole household. Correct?**

Yes. The Portfolio Performance step of the client-review skill, which belongs to Anthropic's meeting-prep-agent plugin, has Claude fill in a table for each account and for the household aggregate. The table has three rows: portfolio return, benchmark return and alpha. It has five columns for time periods: QTD (quarter to date), YTD (year to date), 1-Year, 3-Year and Since Inception. A household with a taxable account and an IRA would therefore get those figures for each of the two accounts and again for the household as a whole.